A legal operations coordinator has to circulate the regulatory digest to executives who prefer Word documents. He also wants to know how he would find out if the saved copy never got made.

Once the reg-feed-watcher skill in the regulatory-legal plugin of Anthropic's claude-for-legal repository has written its Markdown digest, it reports the location and a conversion command: "Digest written to `<path>`. Share as-is, or convert to .docx with Pandoc: `pandoc <path> -o <path>.docx`." He replaces `<path>` with the reported location and runs:

```
pandoc <path> -o <path>.docx
```

A write can fail because of permissions, a missing directory that the user didn't authorize creating, or a disk problem. In that case the skill falls back to chat-only output and says so. It does not silently drop the file request.